# Worked Example: Resolving a Claude Model Alias on Google Cloud

A developer reaches Claude through Google Cloud (Anthropic managed) and finds a model alias in a configuration file. She wants the model ID behind the alias and wants to see which effort levels and thinking types the model reports. The beta Get a Model endpoint covers both needs, because its response can resolve an alias to a model ID and also gives information about that model.

She stores the alias in `MODEL_ID` and runs:

```bash
curl https://claude.googleapis.com/v1/projects/$ANTHROPIC_GOOGLE_CLOUD_PROJECT/locations/global/workspaces/$ANTHROPIC_GOOGLE_CLOUD_WORKSPACE_ID/invoke/v1/models/$MODEL_ID \
    -H 'anthropic-version: 2026-10-21' \
    -H "Authorization: Bearer $(gcloud auth application-default print-access-token)"
```

The URL holds her project, the `global` location and her workspace ID, followed by `invoke/v1/models/` and the alias. The `gcloud auth application-default print-access-token` command supplies the bearer token.

She knows where to look from the endpoint's example response, which describes Claude Opus 5.5: `id` is `claude-opus-5-5`, `display_name` is "Claude Opus 5.5", `line` is `opus` and `lifecycle` is `active`. In her own response she reads `id` to get the model ID.

Next she opens `capabilities.effort`. The example shows one `supported` flag for effort as a whole, plus a flag apiece for `low`, `medium`, `high`, `xhigh` and `max`. Under `capabilities.thinking.types` the example shows four entries, `adaptive`, `between_tools`, `disabled` and `enabled`, each with a `supported` flag.